`session.status_idle` is an event on the Claude Managed Agents session event stream, and by itself it does not mean the agent has finished its turn. A session, which is one running instance of an agent, goes idle transiently in several situations: between parallel tool executions, while it waits for the client to send a `user.tool_confirmation`, and while it awaits a `user.custom_tool_result`. A client loop that reads the stream should therefore not exit just because this event type arrived. It needs to inspect the event's `stop_reason` before deciding whether to stop reading.